The Compliance API includes sessions from the Claude for Microsoft 365 add-ins for Enterprise organizations that have it enabled. No additional setup is needed, and the same Compliance Access Keys apply. The Compliance API is a separate feature from Enterprise audit logs, and activity in the Excel, PowerPoint, Word, and Outlook add-ins is not included in those audit logs or in data exports.